Newfront's contract review tool uses Claude to give CFOs and legal teams insights about coverage gaps and suggested adjustments. Anthropic's case study on the insurance platform Newfront reports that contract reviews are now completed in minutes instead of days. It also says that legal teams have eliminated the need for time-consuming calls and email chains.